**Q: Getting "Invalid signature" on my Zoom bot webhook. Fix?**

Verify that `ZOOM_VERIFICATION_TOKEN` matches the value in Zoom Marketplace. That is the remedy given for this error in the chatbot setup example of the Zoom plugin, a partner-built plugin in Anthropic's knowledge-work-plugins repository.

The variable holds the webhook secret token of your Team Chat bot. The sample uses it as the HMAC-SHA256 key to compute a hash, then compares the result with the `x-zm-signature` header:

```javascript
const message = `v0:${timestamp}:${JSON.stringify(req.body)}`;
const hash = crypto
  .createHmac('sha256', process.env.ZOOM_VERIFICATION_TOKEN)
  .update(message)
  .digest('hex');

if (signature !== `v0=${hash}`) {
  throw new Error('Invalid webhook signature');
}
```

Here `timestamp` comes from the `x-zm-request-timestamp` header. When the check throws, the sample's webhook handler answers with status 401.